**A pre-submission filter for resumable batch jobs**

Before queuing paused or refused Claude turns into a Message Batch, code using the Resumable Messages beta can screen out two groups. One group is refusals from `/v1/messages` that came with a token for retrying on another model. That token is the `available_on_other_model` kind, and it goes back to `/v1/messages` because a batch doesn't accept it. The other group is turns barred from moving to a batch by their own settings, namely turns that set `fallbacks` or `speed` (`Fallbacks` or `Speed` in C# and Go).